Unified Claude, the Claude Desktop message box that combines chat and Claude Cowork, can be controlled by admins in two ways. One is the Unified Claude switch in the Enterprise Admin Console. The other is the `desktopHome` setting, which is delivered through MDM (mobile device management) or through a bootstrap server. These controls matter for organizations on Amazon Bedrock, Google Cloud, or Microsoft Foundry, where unified Claude is on by default in current versions.